Noor is waiting on a database migration and has no idea whether it will take two minutes or two hours. She wants Claude Code to keep checking, but any fixed gap she picks feels wrong.

The bundled `/loop` skill in Claude Code runs a prompt repeatedly while the session stays open, and both parts of `/loop [interval] [prompt]` are optional. When the interval is omitted, Claude self-paces between iterations, so Noor writes only the prompt:

```
/loop check whether the migration finished
```

Leaving out the prompt has a different effect. In that case Claude runs the built-in maintenance prompt, or her own `loop.md`. On another day, when she has no specific check in mind, she can give just an interval:

```
/loop 5m
```